The service locator pattern is how the Zoom Video SDK organizes its API, according to the Windows singleton-hierarchy guide in the partner-built Zoom plugin (anthropics/knowledge-work-plugins). The SDK is described there as a tree of singletons. A developer begins at the root SDK object, `IZoomVideoSDK`, and moves down the tree to reach a specific feature. The guide puts the rule in one line: "You don't construct objects; you traverse to them." Starting the camera is an example of such a traversal:

```cpp
sdk->getVideoHelper()->startVideo()
```